`policy-diff`, in the regulatory-legal plugin of Anthropic's claude-for-legal repository, has a pre-rule branch for an ANPR (advance notice of proposed rulemaking) or an RFI (request for information). These inputs impose no requirements, so the skill tells Claude not to run a full gap-closure diff and not to produce per-requirement "no gap" rows, since nothing exists to diff against. Claude writes a pre-positioning analysis instead: one paragraph that names the future exposure and the policies it would touch.